**Q: I updated my researcher subagent's prompt and the call succeeded, yet the coordinator still acts like it's using the old one. I assumed coordinators always pick up the latest. What gives?**

They don't pick it up automatically. In Claude Managed Agents (beta header `managed-agents-2026-04-01`), a coordinator's `multiagent` roster, the list of child agents it can delegate to, pins each child's version at coordinator create time. After you update a child, existing coordinators keep delegating to the old version.

To fix it, update the coordinator. Updating its `multiagent` field, or any other field, re-resolves the roster against the latest child versions. In Python:

```python
client.beta.agents.update(
    coordinator.id,
    multiagent={
        "type": "coordinator",
        "agents": [standards_researcher.id, lesson_writer.id],
    },
    betas=["managed-agents-2026-04-01"],
)
```